Server certificates in a programmatic-access Helm deployment of Claude Platform MCP tunnels (research preview) stay current through a job that runs once a day and renews as needed. Because the work happens locally and never involves the Tunnels API, the federation rule written for the setup component does not have to be extended to a second identity. The chart supplies the Kubernetes RBAC for a separate ServiceAccount, and that account belongs to the certificate-renewal CronJob.